Backstage at a regional theater, an agent drafts lighting cue sheets and sometimes checks with a stronger model. The developer wanted to log the question asked at each check and found only an empty object.

Nothing is missing. With the advisor tool (Messages API, beta header `advisor-tool-2026-03-01`), the executor model doing the task decides when to consult the advisor model. The assistant's `content` then gains two blocks, `server_tool_use` first and `advisor_tool_result` second. The first looks like this:

```json
{
  "type": "server_tool_use",
  "id": "srvtoolu_abc123",
  "name": "advisor",
  "input": {}
}
```

The `input` field is empty on every call, so the executor has no means of handing the advisor a question through it. The server assembles the advisor's view from the transcript: system prompt, tool definitions, earlier turns, tool results and the executor's text so far. The executor's thinking blocks might not reach the advisor.